**Sending handover markers from a plain Claude client**

Nothing filters the history on a Claude SDK client that was built without the beta client-side fallback middleware. Suppose a batch script loads a transcript recorded by an app that does use the middleware. Any `fallback` block in it, the marker left where a refused request passed to another model, goes to the API intact. For the API to take such a request, it must carry a `server-side-fallback` beta.